# Questions and answers: monitoring a Claude Agent SDK agent with hooks

Hooks are callbacks that the Claude Agent SDK runs when agent events occur.

**How does a TypeScript app send agent notifications to Slack?**
Write a `HookCallback`, cast `input as NotificationHookInput`, and use `fetch` to POST JSON to a Slack incoming webhook URL. The body is ``{ text: `Agent status: ${notification.message}` }``, and it appears in the channel that the webhook targets. With the callback named `notificationHandler`, the registration needs no matcher:

```typescript
options: { hooks: { Notification: [{ hooks: [notificationHandler] }] } }
```

**Can that callback change what the agent does?**
No. `Notification` hooks don't modify agent behavior, so the callback returns the empty object `{}`.

**A hook is registered but never runs. What should be checked?**
Begin with the capitalization of the event name, which must be exact (`PreToolUse`, never `preToolUse`). Next compare any matcher with the value that the event filters on, such as the agent type for `SubagentStop` or the tool name for `PreToolUse`. Finally, see whether the agent hit `max_turns`, because hooks may not fire at that limit.

**Does the message stream report that the app stopped answering?**
It does for two events. The first time a `Stop` or `SessionStart` callback times out in the main session, the stream includes an `SDKInformationalMessage` saying that the app driving the session didn't respond. Continued unresponsiveness yields no more than one per hook type. `SessionStart` callbacks are TypeScript-only.

**Why did an unattended session sit waiting for input after a slow hook?**
Check the Claude Code version. Before v2.1.210, a `PreToolUse` callback timeout reached Claude as a user rejection, which caused unattended sessions to stop and wait.